Tomás leads engineering at a small game studio. He wants artists, designers and testers to be able to ask @Claude, the agent that answers when tagged in chat, about the code from any channel. Only the build team's channel should be able to have it push or merge.

The best practices in the `config-guide` skill of Anthropic's claude-tag-troubleshoot plugin cover this arrangement with two separate identity profiles, one for read-only access and one for read/write access. The first profile carries read-only GitHub permissions and broad network rules, and it is bound at org scope so that every session can read. The second profile carries write permissions, and it is bound only to the specific agent scopes (channels) where Claude should be allowed to push or merge. For Tomás, that means the write profile goes on the build team's channel and nowhere else.